**Q: I assumed our provider invoice would break down Claude usage by developer, since everyone signs in to the Claude apps gateway individually. It shows one line. Did we misconfigure something?**

Probably not, because that is the default behavior. A Claude apps gateway forwards all inference through one shared upstream credential, the credential the gateway itself uses to call your provider. Your provider's bill therefore attributes everything to that credential and not to the individual developers behind it.

On Amazon Bedrock, per-developer AWS cost attribution changes this. If what you want is a ceiling on each person's use of the shared credential, the gateway's spend limits provide daily, weekly, or monthly caps per developer.